Hannah's craft-class marketplace ran as a free prototype for a handful of beta users, and next month it starts taking payments from the public. She asks whether her simple protections can stay as they are a while longer. Anthropic's Founder's Playbook, a guide for AI-native startups, says that at the Launch stage security and compliance are no longer deferrable. Vulnerabilities that were theoretical with a few beta users become real exposure once real users depend on the product in production. Compliance requirements that didn't apply to a prototype apply the moment a startup is handling customer data, processing payments or selling into regulated industries.

The guide recommends a systematic security and compliance review before production scale arrives, not after. Hannah should treat everything the review surfaces as a required remediation rather than a suggestion, and complete it before the next wave of users arrives.